"Expect the same text to use more tokens" is one of Anthropic's warnings for developers migrating from Claude Haiku 4.5. A token is the unit a model uses to count text, so an identical passage should be expected to measure longer after the move. The warning appears among the changes that can break existing code on Claude Haiku 5.5 (`claude-haiku-5-5`).